# Design note: two ways to get less output, tested

**Question.** A Claude agent produces more text than the team wants to pay for. One engineer suggests dropping `max_tokens`, the per-response length cap, to 16,384. Another suggests rewriting the final-answer instruction.

**Evidence on the cap.** Anthropic's internal repository-task benchmark gave each task one attempt, at each model's default effort on the Messages API. Claude Fable 5.2 solved 20.3% of tasks at 16,384 and 77.4% at 64,000, while cost per solved task went from $27.96 USD down to $24.42 USD at list prices. Claude Opus 5.5 moved from 57.6% to 75.6% and stayed at $5.38 USD. Each pair is valid within its model; the two models ran separately and should not be ranked against each other from these numbers.

The mechanism is the occasional long turn. With a higher cap, 1.7% of Claude Fable 5.2's turns exceeded 16,384 tokens. An attempt needs only one such turn to be ended, which is how so small a share stopped 85% of attempts.

**Evidence on the instruction.** A bug-report triage agent on an earlier model was run three times under each of three formats. Cost per run was $1.40 USD for a six-section memo, $0.57 USD for two lines and $0.49 USD for one line. All were 78% to 85% correct, differing by no more than run-to-run noise.

**Decision.** Keep the cap at 64,000 and change the prompt to request only the answer that someone will read. In these measurements the low cap removed solved tasks without lowering their price, whereas the shorter format removed cost without a measurable loss of accuracy.